**Sprint triage notes: four tickets on the Claude integration**

*The team maintains several TypeScript services that use Anthropic's SDK packages.*

**Ticket A: "Switch to API version `2026-10-21` in config."** Rewritten as a dependency task. With `@anthropic-ai/sdk`, requests carry the Claude API version that was current at the release of the SDK's major version, so a new API version comes from a major upgrade. The first SDK version to use `2026-10-21` is 1.0.0, and the service on an earlier version needs that upgrade.

**Ticket B: "Auto-merge all minor bumps of `@anthropic-ai/sdk`."** Accepted only with the type check and tests as gates. The package generally observes SemVer and treats backward compatibility as a priority, but a minor release can include three sorts of incompatible change. It may alter static types without breaking runtime behavior. It may rework internals that are technically public yet neither intended nor documented for external use. It may also make a change that the vast majority of users aren't expected to notice in practice.

**Ticket C: "Connect the reporting service to Claude Platform on AWS."** Run `npm install @anthropic-ai/aws-sdk` and use `AnthropicAws`. Record in the ticket that this client is in beta. The workspace can be supplied as `workspaceId` in the constructor or through `ANTHROPIC_AWS_WORKSPACE_ID`. We chose the environment variable so that each deployment sets its own value.

**Ticket D: "A partner deployment reaches Claude through Microsoft Foundry."** Add the Foundry package and build that deployment on its `AnthropicFoundry` client:

```bash
npm install @anthropic-ai/foundry-sdk
```